ElevenAgents, as described in the ElevenLabs listing in the Claude marketplace, lets users create natural-sounding AI voice and chat agents by describing what they want. The listing names five uses for these agents: customer support, phone answering, appointment scheduling, billing questions and lead qualification. The ElevenLabs plugin connects Claude to an ElevenLabs workspace so that this building happens within the chat.